Privacy mode in Claude's Personal Finance, a beta setting that hides balances, works on four platforms. It runs on the web and on desktop, on Android 13 or later, and on iPhone with the latest version of the app. The Claude changelog listed these platforms and their version conditions when it announced the feature on December 18, 2026.